Roofing crews ask a dispatch app whether conditions allow work at a job site. The developer has Claude's description of the lookup in one file, the argument checks in another and the function in a third, and he wants them together.

In the Anthropic TypeScript SDK, the beta helper `betaZodTool` bundles a tool's `name`, `description`, Zod `inputSchema` and `run` function in one object. `run` receives the input and can return a string as the tool's result.

```typescript
import { betaZodTool } from "@anthropic-ai/sdk/helpers/beta/zod";
import { z } from "zod";

const anthropic = new Anthropic();

const weatherTool = betaZodTool({
  name: "get_weather",
  inputSchema: z.object({ location: z.string() }),
  description: "Get the current weather in a given location",
  run: (input) => {
    return `The weather in ${input.location} is foggy and 60°F`;
  }
});

const finalMessage = await anthropic.beta.messages.toolRunner({
  model: "claude-opus-5-6",
  max_tokens: 1000,
  messages: [{ role: "user", content: "What is the weather in San Francisco?" }],
  tools: [weatherTool]
});
```

`toolRunner()` hands the model's input to `run` and returns the result to the model. He replaces the fixed string with his real lookup.